An IT contractor building a manifest for a law office's Claude Office add-in switches the gateway to Microsoft sign-in tokens. He wonders which other settings must come along and which old ones he can drop.

In the `claude-for-msft-365-install` plugin, `gateway_auth_source=entra` makes the add-in use the user's Entra access token as the gateway credential. It depends on `entra_scope`, and because of that it also needs `graph_client_id` and `entra_sso=1`. The `build-manifest.mjs` script enforces this requirement, so he has to supply all three keys.

Two keys can go. The setting implies `gateway_auth_header=authorization`, so writing that key out is unnecessary. A `gateway_token` should not be set alongside it: the token is ignored, and the script prints a warning when it finds one.